**What to open on the firewall**

Sam, a network engineer at a regional retailer, receives a ticket: allow whatever Claude needs to reach GitHub. Outbound traffic is blocked by default, and the company runs Claude Desktop on third-party inference with the local GitHub connector, the server bundled in the app.

Both the server and the sign-in flow call GitHub from the device. On top of Claude Desktop's base egress hosts, devices therefore need outbound HTTPS access to `github.com` for OAuth device-flow sign-in and to `api.github.com` for GitHub API calls.

The list changes for enterprise setups. GitHub Enterprise Server needs the instance's own host instead of those two. A GitHub Enterprise Cloud tenant on `ghe.com` needs `<tenant>.ghe.com` and `api.<tenant>.ghe.com` instead. Sam doesn't have to allow egress to any Anthropic host for GitHub data.